**Why file tools can reach memory stores without extra setup**

In a Claude Managed Agents (beta) self-hosted sandbox, each attached memory store has a local copy at `/mnt/memory/<store>/`. The file tools can reach these directories because they are placed in the `allowed_roots` list of `AgentToolContext`, the execution context for tool calls. When a store is attached with `access: "read_only"`, its directory goes into `read_only_roots`, so `write` and `edit` refuse paths there. (These are the Python names; TypeScript uses `allowedRoots` and `readOnlyRoots`, and Go uses `AllowedRoots` and `ReadOnlyRoots`.) You don't add these entries yourself when running `EnvironmentWorker`, the end-to-end SDK worker, because it adds them.